If a repository could choose the launcher for Claude Code, a committed file could insert its own binary ahead of all Claude Code processes on a machine. Claude Code rules this out by refusing launcher configuration at the project and local level. The two forms are handled slightly differently: the `CLAUDE_CODE_PROCESS_WRAPPER` variable is skipped with a debug log warning, while the `processWrapper` key isn't read at all. User settings in `~/.claude/settings.json` and managed settings are the valid places; the excluded files are `.claude/settings.json` and `.claude/settings.local.json`.